Tracing a customer's data through a vendor AI contract raises questions at several points. One is location: the place of processing and the destination for inference. Another is the end of the relationship: the fate of the data on termination and the timeline for deletion. A third is whether a sub-vendor supplies the model, whether the vendor discloses it, and which party's terms govern. Anthropic's claude-for-legal repository files these under data residency, term and termination, and subprocessors/model providers in its vendor-ai-review skill.